**Q: All my outlines live in Box. If I hook it up, the law-student plugin can pull them in so I stop pasting, yes? And how do I do that?**

Yes, connecting Box makes document pulls automatic. The cold-start-interview skill of the law-student plugin, in Anthropic's claude-for-legal repository, gives example instructions for two products. In Claude Cowork, go to Settings → Connectors → Add → Box, then sign in. In Claude Code, add the Box MCP to your config or use `/mcp`. The plugin also works without Box, in which case you paste documents instead of pulling them. After adding the connector, run the interview with `--check-integrations` to re-run only the integration check.